# Questions about timeouts in the Anthropic TypeScript SDK

**I raised `timeout`, so why does my stream still fail after a quiet stretch?**

For streaming requests and file downloads, the `timeout` option in `@anthropic-ai/sdk` applies only until the response headers arrive. Silence after that falls under a separate rule: a started stream fails once 5 minutes pass with no data. The `streamIdleTimeout` option adjusts this on the client or per request, taking milliseconds or `null` for no limit.

**I set `streamIdleTimeout` to 15 minutes on Node.js. Is that enough?**

No. The `fetch` implementation on Node.js has a 5-minute limit of its own. Raise it alongside the SDK option by giving `fetchOptions` a dispatcher from undici version 7:

```typescript
import Anthropic from "@anthropic-ai/sdk";
import { Agent } from "undici"; // version 7

const fifteenMinutes = 15 * 60 * 1000;

const client = new Anthropic({
  streamIdleTimeout: fifteenMinutes,
  fetchOptions: { dispatcher: new Agent({ bodyTimeout: fifteenMinutes }) }
});
```

**Why does a short `timeout` hit my non-streaming calls so often?**

Headers for a non-streaming request are sent only when the whole response is ready. The limit therefore has to fit Claude's entire response time as well as the reading of the body.

**What happens when an attempt goes over the limit?**

The SDK tries again, by default two more times. An error reaches your code only if the last attempt fails as well. When that attempt times out, the error is `APIConnectionTimeoutError`, and a handler for `APIConnectionError` catches it because the first class is a subclass of the second.